**Q: A teammate told me Anthropic's mcp-builder skill has every tool in a Python server format its failures through one shared function instead of wording them tool by tool. True?**

Yes. The skill's Python MCP server guide, in Anthropic's anthropics/skills repository, asks for clear, actionable error messages and demonstrates a single helper for producing them:

```python
def _handle_api_error(e: Exception) -> str:
    '''Consistent error formatting across all tools.'''
```

The helper takes an exception and returns a string, and each string it returns begins with "Error:". Its docstring states the purpose, which is consistent error formatting across all tools. One of its messages, "Error: Resource not found. Please check the ID is correct.", shows what actionable means here: it names the problem and suggests a next step.